Letting Claude call Java code automatically involves three steps with the SDK's beta tool runner. A class describes the tool's input, carrying `@JsonClassDescription` on itself and `@JsonPropertyDescription` on each field. That class and a lambda are joined by `BetaRunnableTool.of(SearchDocuments.class, input -> ...)`, giving a tool such as `searchDocuments` below. Finally the tool is added to the request parameters with `.addTool(...)`, and those parameters go to `client.beta().messages().toolRunner(...)`. The object this returns, which yields one `BetaMessage` per pass of a for-each loop, is a `BetaToolRunner`.

```java
BetaToolRunner runner = client.beta()
    .messages()
    .toolRunner(MessageCreateParams.builder()
        .model(Model.CLAUDE_OPUS_5_6)
        .maxTokens(1024)
        .addUserMessage("Find documents about coastal fog")
        .addTool(searchDocuments)
        .build());

for (BetaMessage message : runner) {
    IO.println(message);
}
```